**`ZoomMtg.setZoomJSLib` and the China CDN**

`ZoomMtg.setZoomJSLib` is the call that makes the Zoom Meeting SDK for Web load from the China CDN. The zoom-meeting-sdk-web skill in the partner-built Zoom plugin shows it with two arguments: the library address `https://jssdk.zoomus.cn/{VERSION}/lib`, where `{VERSION}` is a placeholder, and the path `/av`. The order of calls matters, because this setting must be in place before `preLoadWasm()` runs.

```javascript
// Set before preLoadWasm()
ZoomMtg.setZoomJSLib('https://jssdk.zoomus.cn/{VERSION}/lib', '/av');
```